**`anthropic-beta` is sent automatically by `beta:` commands**

`anthropic-beta` is the request header associated with beta resources of the Claude API. In the `ant` CLI, any command in the `beta:` namespace sends the appropriate value for its resource, so there is nothing to pass by hand. The flag `--beta <header>` exists only to override that default, for example to opt into a different schema version.

```bash
ant beta:agents list
```

This command already carries the right header for agents.